**What format does the agent have to answer in, in the Claude Cookbook tool evaluation notebook?**

The Python "Tool evaluation" notebook in the Claude Cookbook (September 10, 2025) passes a system prompt named `EVALUATION_PROMPT`. That prompt tells the agent it must use the available tools to complete the task and then produce three tagged parts. A summary of each step goes in `<summary>` tags, feedback on the provided tools goes in `<feedback>` tags, and the final answer goes in `<response>` tags. The prompt also fixes one point of order: the response goes last. A compliant reply has this shape:

```
<summary>...</summary>
<feedback>...</feedback>
<response>...</response>
```